**Self-test: thinking-block controls and compaction on Claude Fable 5.1**

These exercises concern the Claude API's prefix check, under which a thinking block passes only while everything before it in the request is unchanged.

**1. You want a request rejected whenever a thinking block fails the check. What do you set?**
Set `thinking.block_binding.prefix_mismatch_behavior` to `"error"`, which makes the API return a 400 error. The setting needs the `thinking-binding-controls-2026-08-01` beta header.

**2. What does the other value do, and how does it help with debugging?**
`"drop_block"` makes the API drop the invalid blocks. Running a session in that mode, with the same beta header, while logging `input_transformations` is a way to find edits that an agent harness (the code that builds each request) makes to earlier turns.

**3. Can you find such edits without that setting?**
Yes. Capture the exact requests the harness sends over a few normal turns, then confirm that consecutive ones are the same up to the appended turns.

**4. Client code replaces a long history with one summary message and the new user turn, and nothing else. Does the check fail?**
No. The replacement carries over no thinking blocks, so there is nothing to fail, and Claude Fable 5.1 thinks afresh on the compacted conversation. This is one approach to client-side compaction.

**5. True or false: compacting as early as possible is the economical choice on Claude Fable 5.1.**
Not reliably true. Cache reads on this model cost $0.25 USD per million tokens, 2.5 percent of its input price, so early compaction can strike the wrong balance between cost and intelligence. Try later compaction points. The figure shouldn't be carried over to other models, since the price of a cache read differs by model.